**Deciding how much Claude does on its own in Claude Science**

How freely should Claude proceed while it analyzes your data? In Claude Science, which adds plugins and interactive viewers to Claude, you answer that question from the message box. There are two choices. One lets Claude keep going without pausing at every step, and the other makes it ask first about new tools and new sites. These choices are named **Auto** and **Manual**, and together they make up the permission setting, which governs Claude's level of independence.